# How to move your personal Claude data into a Claude Enterprise workspace

These steps apply when your organization's admin has claimed your work email domain, which closes personal Claude accounts on it, and you want the "Bring what you can" option. The option isn't available if the organization has enabled HIPAA readiness or customer-managed encryption keys (CMEK).

1. **Get a seat.** Ask your admin for a seat in the organization. You can't bring data without one.
2. **Save what stays behind.** Custom skills, Claude Docs, Cowork tasks in the cloud, and connected apps don't move, and other items may not either.
3. **Open the options.** On the web or in Claude Desktop, find the banner at the top titled "Choose what happens to your personal data" and click "See options." It appears in your personal account, and in your organization if you've already joined.
4. **Review and confirm.** A list of what will and won't move is shown before you commit.
5. **Sign in again.** Finishing the move signs you out on every device. Enter your work email at claude.ai, and you're redirected to your company's single sign-on (SSO) page. If that fails, your IT admin may need to set you up in the identity provider.

## What follows

Moved data stays in the organization's workspace. The personal account closes and is deleted with anything left in it, per Anthropic's data retention practices, and this is irreversible. For Apple App Store subscribers, closure comes a few weeks after the move, followed by deletion.

A Pro, Max, or Ultra subscription bought directly from Anthropic is canceled automatically once you choose, with a prorated refund for unused time. For Google Play, Anthropic asks Google Play to cancel and refund; check there and cancel if the plan remains active. App Store subscriptions you cancel yourself.